`deploymentMode`, the Claude Desktop key that restricts a device to third-party inference or to standard claude.ai sign-in, needs careful timing on Linux. A version earlier than 4.16336.0 treats it as a key that it doesn't recognize. An administrator therefore adds it to a device's managed configuration file, `/etc/claude-desktop/managed-settings.json`, only after that device has updated.